Dae-jung leads a mobile app team. He had put a setting in the project repository so that Claude Code's Remote Control would start automatically for everyone who worked in it. After an update, it stopped starting, and a teammate asked him what broke.

Nothing broke; Claude Code 2.1.222 changed the rule. Repo-local settings, meaning `.claude/settings.json` or `.claude/settings.local.json`, can no longer turn Remote Control auto-start on. They can still turn it off, so a repository setting that disables auto-start keeps working.

Turning it on now happens at user scope. Each teammate who wants Remote Control to start automatically opens `/config` in Claude Code and enables it there. Dae-jung's repository setting no longer has the power to enable it for them.